**Questions developers ask before handing their agent loop to Claude Managed Agents**

*I already call the Messages API. What would change?*

The Messages API gives you direct prompting access to the model, and the agent loop around it is yours to write. That arrangement is best when you want a custom loop and fine-grained control. Claude Managed Agents, currently in beta, is Anthropic's other way to build with Claude: a pre-built, configurable agent harness that runs in managed infrastructure.

*What does the harness take off my plate?*

It supplies the harness and infrastructure that let Claude work as an autonomous agent. You write no agent loop, sandbox, tool execution layer or runtime. Claude gets a fully managed environment in which it can read files, run commands, browse the web and run code securely.

*Do I have to add prompt caching myself?*

Prompt caching is built into the Managed Agents harness, along with compaction and other performance optimizations aimed at efficient, high-quality agent output.

*My jobs take two hours and make many tool calls. Is that a fit?*

Yes. Managed Agents is best for long-running tasks and asynchronous work, including tasks that last minutes or hours and involve multiple tool calls.

*Users come back to a task several times. Does the work carry over?*

A session, which is one running instance of an agent, is stateful. Its filesystem and conversation history persist across multiple interactions.

*When should I stay on the Messages API?*

Stay when the loop itself is something you need to design and control in detail.